Cyber Verification Program (CVP) Red Team Access has a route for smaller testing firms that lack a CVE Numbering Authority listing, full membership in the Forum of Incident Response and Security Teams (FIRST), a recent CVE credit, or a testing accreditation. Such a firm needs all four of these: business registration at least one year old, public information about its testing services, at least two testers with offensive security certifications, and a redacted statement of work, test report, or client reference from the last 12 months. Anthropic doesn't guarantee approval to firms that match.